Creating a dream returns a resource with `status: "pending"`, and the work happens afterward, asynchronously. To learn how this research-preview memory curation job in Claude Managed Agents is progressing, an application fetches it again by ID. Each fresh copy carries the latest status and the input token count, and the loop below, which pauses with `time.sleep(10)` between fetches, exits once the status is neither `pending` nor `running`. The Python SDK call that does the fetching is `client.beta.dreams.retrieve`.

```python
while dream.status in ("pending", "running"):
    time.sleep(10)
    dream = client.beta.dreams.retrieve(dream.id)
print(dream.status, dream.usage.input_tokens)
```